**Letting users share a skill with a whole group on Claude Enterprise**

When a user on a Claude Enterprise plan can't share a skill with a group, an admin has up to three places to check. The organization's **Share with groups** toggle starts off and has to be enabled. Where custom roles are in use, the person sharing needs a role that includes the **Share skills with groups** capability. Finally, the group itself has to be opened to sharing: in that group's visibility settings, the admin turns on **Share resources with this group**.